**An annotated session: from `/claude-api migrate` into `build-eval` and back**

A developer who maintains a Claude-powered meeting-notes app starts `/claude-api migrate` to move to a newer model. That workflow sends her to `/claude-api build-eval`, which produces an eval: reviewed inputs, a runner script, a grader and a baseline score. The output for this flow sits in `.claude/hillclimb/meeting-notes/`. The figures below are invented for the example.

**First, the assistant measures.** It counts files and bytes under `.claude/hillclimb/meeting-notes/` twice, once including `traces/` (the transcripts) and once without it. It adds the runner and input files, which this repo keeps in a different directory.

**Then it asks one question with three choices:**

- Commit the eval (Recommended): 11 files, ~1 MB
- Commit the eval and transcripts: 71 files, ~9 MB
- Don't commit

The quoted sizes are real counts from disk, so she can see what each choice adds to the repo. The third choice fits a one-off eval that nobody plans to rerun.

**She picks the first option, and the assistant carries it out.** It stages the files, writes the `.gitignore` lines and commits:

```bash
git commit -m "Add meeting-notes eval, baseline score 0.82"
```

The message contains the two things this commit is expected to state: the name of the flow and the baseline score.

**Control goes back to the migration.** Because `migrate` was the caller, the assistant recommends no further workflow and resumes `/claude-api migrate`. An entry from `hillclimb`, `cost-optimize` or `latency-optimize` ends the same way, with the commit decision first and the return to the caller second.